**Q: Claude reports "Couldn't reach" for my MCP connector, yet my access logs have zero entries for the attempt. How can it fail without ever hitting my server?**

An empty log is what you get when Claude rejects the hostname up front. Connectors on claude.ai run on Anthropic's infrastructure and contact your MCP server over the public internet. Before sending anything, Claude resolves the server's hostname and validates the addresses that come back. If even one of them isn't globally routable, the connection is refused before any HTTP request leaves Anthropic's network. Your server therefore has nothing to record, and Claude displays "Couldn't reach." Look at what your hostname resolves to from outside your own network, since the problem may be in DNS and not in your application.